**Our admin definitely typed a comment when she accepted a risk, and I can see it on the Security posture page. In the Compliance API response, `comment` is null. Did it get lost?**

The `null` is not evidence of that. The endpoint `GET /v1/compliance/organizations/{organization_id}/security_posture` returns no comments, including ones that the Security posture page displays. Each attestation's `comment` comes back as `null`, and the top-level `comments_status` field, which explains how to read a `null` comment, is either `not_enabled` or `not_permitted`.

For that reason, neither a `null` comment nor a `comments_status` of `not_enabled` tells you that the attestation was saved without a comment. Avoid reporting such attestations as uncommented.